Agent Skills fall into two categories by author. Anthropic supplies pre-built Skills, and developers write custom Skills. The structure is shared: every Skill is a modular package of instructions and metadata, optionally accompanied by resources such as scripts and templates. Usage is shared too. On a supported model such as `claude-haiku-5-5`, Claude applies a Skill of either category automatically, provided that it is available in the environment and relevant to what was asked.